**Giving sandboxed commands their SSH access back**

Developers at a logistics firm now finish work in Claude Desktop Code sessions and switch to a separate terminal to push. In Claude Desktop 18.57950.2 and later, saved SSH and cloud logins are hidden from sandboxed commands when Claude Code's own settings turn on the sandbox or managed settings tighten it.

Their administrator changes the Claude Code managed settings where the session runs, on the device or on the SSH host. She sets `parentSettingsBehavior` to `"merge"` and adds one of these:

* **The preset:** set `sandbox.credentials.preset` to `"none"`. This also opens Claude Code's own sign-in file, `~/.claude/.credentials.json`. While `blockReadsOutsideWorkingDirectories` is on, the preset opens nothing.
* **A list of paths:** in place of the preset, list paths such as `~/.ssh` in `sandbox.filesystem.allowRead`.

Since the team needs only git over SSH, she lists `~/.ssh`.